**If I put my staging site in `url` in launch.json, that counts as pre-approving it in Claude Desktop, right?**

It doesn't. In the Claude Desktop Code tab, a `url` in `.claude/launch.json` that points anywhere other than localhost goes through site approval, the same approval that applies to a new site Claude opens in the preview. Listing the address in the file also doesn't get around your organization: policies that restrict external sites in the preview remain in force.

External addresses do have one freedom that localhost ones lack, which is that they may include a path. Only localhost addresses (`localhost`, `*.localhost` subdomains, `127.0.0.1`, and `::1`) open directly, and those must be the bare origin.